Positions a company takes in a regulatory comment or response bind it and can be turned against it in later proceedings, according to a warning in Anthropic's claude-for-legal repository. The same warning notes that such a submission publicly states the company's position and sits on the record in the rulemaking or enforcement matter. It is shown to non-lawyer users, before a "filing" decision is logged or a draft for submission is produced, by the `comments` skill of the regulatory-legal plugin.